When a workflow needs to outlast the departure of the people who ran it, its institutional knowledge can be encoded in reusable instructions for Claude. A similar approach serves a team that wants to record and pass around its domain expertise, whether that is a set of writing guidelines, code review standards or a research methodology. For both purposes, Anthropic's December 19, 2025 article on skills and Model Context Protocol (MCP) servers points to skills.